Poor protein clustering is normal when a CITE-seq dataset has few proteins, because totalVI uses RNA for structure. A memory error, by contrast, has a fix: it comes from having too many genes, and lowering `n_top_genes`, the count of highly variable genes retained, addresses it. These two entries belong to the troubleshooting table of the totalVI reference in the scvi-tools skill, which Anthropic includes in its Bio-Research plugin in the anthropics/knowledge-work-plugins repository.